**`PATH` for local sessions in Claude Desktop on Windows**

`PATH` lists the folders your system searches for programs such as `npm`. For local Claude Code sessions in the Code tab of Claude Desktop on Windows, set it in your user or system environment variables, then quit and reopen Desktop. A PowerShell profile is the wrong place for it, because Desktop doesn't read PowerShell profiles.